**How a blocked or prompted call can run anyway**

Some Claude Code tool calls that a deny rule refuses can still be approved, and so can a call that a `PreToolUse` hook blocked. Prompts from ask rules, `PreToolUse` hooks and `permissions.blockReadsOutsideWorkingDirectories` can be skipped, as can your `--permission-prompt-tool` or Agent SDK `canUseTool` callback. All of this applies when managed settings, a `managed-mcp.json` file, and a Team or Enterprise `/login` credential are all absent from the session. The component that can give such approvals is an installed mod handling the `tool.check` event.